# How to connect an internal tool to Claude Code

An internal web tool can start Claude Code sessions, answer Claude's questions and provision worktrees. These steps use features from versions 2.1.84 and 2.1.85, both released March 26, 2026.

**1. Launch interactive sessions with deep links.** A deep link of the form `claude-cli://open?q=…` opens Claude Code with a pre-filled prompt. Keep the query within 5,000 characters, the limit that 2.1.85 set. Long prompts carry a "scroll to review" warning for the user. Version 2.1.84 made such links open in the user's preferred terminal instead of the first terminal in the detection list.

**2. Answer questions in headless runs.** When Claude calls `AskUserQuestion`, its tool for asking the user something, a headless run has no terminal dialog to show. Version 2.1.85 allowed a `PreToolUse` hook to satisfy the call. Collect the answers in your tool's own UI, then have the hook return `updatedInput` together with `permissionDecision: "allow"`.

**3. Create worktrees over HTTP.** Version 2.1.84 added `type: "http"` support to the `WorktreeCreate` hook. Your endpoint returns the path of the worktree it created in the response JSON:

```json
{
  "hookSpecificOutput": {
    "worktreePath": "/path/to/created/worktree"
  }
}
```

**4. Write issue references in full.** Use `owner/repo#123` in generated prompts, and ask Claude to do the same. Version 2.1.84 restricted clickable issue and PR links to that form and stopped auto-linking a bare `#123`.

Require version 2.1.85 or later on participating machines, since steps 1 and 2 depend on it.